Security analyst Dana asks her company's report search about a specific incident ID and gets unrelated passages at the top. The search uses embeddings alone, and she wants evidence that adding keyword matching would help before asking engineers to build it.

Claude Academy's "Claude with Amazon Bedrock" course tests a very similar case. Its hybrid search combines vector search with BM25 lexical search and merges the results with Reciprocal Rank Fusion, where a higher score means a more relevant chunk. For the query "what happened with INC-2023-Q4-011?", hybrid search gave significantly better results than either method alone. Pure vector search returned unexpected results. Hybrid search placed the cybersecurity incident report first (Section 10, Cybersecurity Analysis, about 0.0325), followed by related software engineering content (Section 2, about 0.0320). Dana can run one of her own incident IDs through the same comparison.